**Timeline: one seized machine across several morning pulses**

This illustrative sequence follows a hypothetical press through runs of the morning-plant-pulse skill in the Claude for Manufacturing plugin, whose engine keeps a list of machines to lock out.

**Day 0.** An open stop on the press says "seized". A stop, maintenance order or diagnosis record with that word lists a machine. "Crash" or "locked up" would also have counted on an order or diagnosis, and those two, along with "jam", "stuck", "froze" and "locked", count on an open repair order, an open stop or a stop of an hour or more. Columns that name a line, cell, site, customer or product, and bare part numbers, are checked for "seized" alone. In the downtime rankings, always shown both `by_asset` and `by_code` and ordered by minutes and by events (ranks go 1, 2, 2, 4), the ongoing stop is an event without minutes. Had it been uncoded, it would appear in the uncoded count stated first, because `by_code` never holds `Other` or blank.

**Day 1.** A breakdown-diagnosis record arrives and matches the MES (manufacturing execution system) downtime row on asset plus start time, so the stoppage counts once. A record in `safety_flagged` leads the page; one in `blocked_safety_unknown` goes in the first list and enters no figure or ranking. Either way the press stays listed, since a diagnosis never takes a machine off.

**Day 2 or later.** Good output reported two or more days after the record releases the press, unless the newest export still holds an open repair order or open stop that says "seized", which keeps it on.

**Day 7 or day 30.** For a machine that has no output rows at all, release comes after 7 days, or after 30 while another record shows it down, unless the stop or order is still open.